**Can an invitation stay open for a month, or close after a week?**

Neither is possible on Claude Platform. Three weeks, counted as 21 days, is how long an invitation to join an organization lasts before it expires, and no setting changes that figure in either direction. An admin who wants an unaccepted invitation gone sooner can delete it. These invitations are organization invites, one of the resources handled through the Admin API alongside members, workspaces and API keys.